**`#123` used to be clickable in Claude Code. Now it's plain text. What happened?**

Claude Code 2.1.84, released March 26, 2026, changed how issue and PR (pull request) references are linked. After that release, a reference became a clickable link only when it was written in the full form, with the owner and repository in front of the number:

```
owner/repo#123
```

A bare `#123` was no longer auto-linked, so the plain text you see matches an intentional change. To get a clickable reference, it has to be written as `owner/repo#123`, with the real owner, repository name and number. Running `claude --version` shows whether your install is 2.1.84 or later.